**We're generating a settings dropdown for our Claude Managed Agents agents. For geography I planned two choices, US and global, with blank meaning global. Is that right?**

The two choices are right, but blank is a separate state. `inference_geo`, the field inside the agent's `model` object that pins which geography serves model requests, accepts only `"us"` or `"global"`. Leaving it out isn't the same as writing `"global"`. An agent with neither value has no pin, and each of its model requests uses the workspace's default inference geo as it stands at the moment that request is served.

Label your dropdown with three states: pinned to `"us"`, pinned to `"global"`, and unpinned, which follows the workspace default. Either pin must be allowed by the workspace's `allowed_inference_geos`.